**Custom settings** is the way to deploy Claude Sonnet 5.6 (`claude-sonnet-5-6`) on Microsoft Foundry. During deployment you choose the model's hosting option, which determines where your prompts are processed. **Hosted on Azure** is the default option. It doesn't support some features, and it isn't available to every Azure subscription.